The catalog mapping table in the Claude Commerce Agents backend guide (Anthropic's anthropics/commerce-agents repository) covers three models. Where parent records are not purchasable, the parent becomes the family (the record with options) and each child a variant. Where a shopping feed lists SKUs sharing a group key, the family is synthesized: a prefixed group key as its id, the first row's title and image, and options gathered from the rows. Where a product shell always has variants, a one-variant product is served as a plain, option-free record under the variant's id.